Planning a sprint means deciding which work fits, how much capacity the team has and what the goals are, then writing those decisions down as a plan. Anthropic's GitHub repository anthropics/knowledge-work-plugins includes a skill that covers these four steps of scoping, capacity estimation, goal setting and drafting. It ships inside the product-management plugin and is named `sprint-planning`.